**Before I let people ask Zoom's AI questions in my Windows app, is there some legal text I'm supposed to show? How do I get it?**

There can be, and the Zoom Meeting SDK for Windows supplies the text. The partner-built Zoom plugin in Anthropic's knowledge-work-plugins repository shows the pattern on `IMeetingAICompanionQueryHelper`, the helper for AI Companion Query (AI Q&A about meeting content). Call `IsAICompanionQueryLegalNoticeAvailable(isAvailable)`, which fills a bool out-parameter. Only if that bool is true do you fetch the two strings, both returned as `const zchar_t*`, and display the notice to the user.

```cpp
bool isAvailable = false;
queryHelper->IsAICompanionQueryLegalNoticeAvailable(isAvailable);
if (isAvailable) {
    const zchar_t* prompt = queryHelper->GetAICompanionQueryLegalNoticesPrompt();
    const zchar_t* explained = queryHelper->GetAICompanionQueryLegalNoticesExplained();
    // Display legal notice to user
}
```